A print shop's quoting assistant loads each conversation from database rows, tidies the text with `.strip()`, and rebuilds the request. A price of `12.50` comes back as `12.5`. Comparing two requests with the diff script `prefix_diff.py` produces a wall of `changed at char N` lines spread across messages.

Preserved thinking on the Claude API verifies that the conversation before a replayed `thinking` block is unchanged. A lossy round trip through the app's own message model alters many blocks slightly: interior whitespace, number formatting, coerced keys, trimmed text. The diagnosis is pattern `reserialized`, kind `blocks_modified`. Typical culprits are `from_dict`/`to_dict` conversions, JSON re-encoding of the history and `.strip()` on content.

The shop should persist the wire JSON, meaning the messages as they were actually sent and received, and replay that. Its row objects can still drive screens and reports, but requests are never rebuilt from them.